**Add user profile**, on the Claude Console's User profiles page (platform.claude.com/user-profiles), is one of two ways for an Organization Admin to mark a customer for Enterprise Frontier Safeguards (EFS). The other is to open an existing user profile and turn on **EFS eligible**. The **Eligibility list version** control preselects the newest version of Anthropic's eligibility list, so an admin who matched the customer against an older version needs to select that version there.